Chen manages the claude.ai organization for an online furniture retailer. An engineer in another office writes that the server is up and ready for Claude's sessions, and Chen would like to check from the browser, since she can't log in to that machine.

The company uses a Claude Code self-hosted environment, which is in public beta on Team and Enterprise plans and runs cloud sessions through runner processes on the organization's own hosts. Chen opens the **Cloud environments** admin page at claude.ai/admin-settings/cloud-environments and reads the environment's status. It changes from **No runners deployed** to **Healthy** within a few seconds of a runner starting.

To see the runner itself and not only the status, she opens the environment's **Activity** tab and selects the **Runners** view. The engineer gets the same confirmation in the terminal, where the runner logs `Registered: runner_id=<runner-id>`.